To confirm that a processor is properly bound in a Data Processing Agreement, a reviewer checks for help with data subject requests, security obligations, breach notification, DPIAs (data protection impact assessments) and prior consultation. The reviewer also checks that appropriate technical and organizational measures are described per GDPR Article 32, that authorized staff have made confidentiality commitments, and that processing follows only the controller's documented instructions unless the law requires otherwise. These items come from the processor obligations in the DPA checklist of the compliance-check skill in Anthropic's legal plugin, which does not give legal advice.